**Walk me through one cycle of the Claude bash tool. After I return a result, is the exchange finished?**

Not necessarily. Each call to the bash tool (`bash_20250124`) on the Claude API is one round trip between Claude and your application:

1. Claude returns a `tool_use` block holding the `command` it wants run.
2. Your application runs that command in its bash session.
3. Your application sends the output to Claude in a `tool_result` block, with stdout and stderr together.
4. Claude either requests another command in the same session or responds with text.

Because of step 4, your code should loop. Another `tool_use` block means another round trip in that session, while a text reply means Claude has no further command for you to run at that point.